"Cannot find symbol: JsonValue" is what the compiler says after a developer pastes resume-after-disconnect logic into a pet-sitting marketplace's Java service. The editor suggests classes of that name from other libraries.

The reconnect-and-tail pattern for Claude Managed Agents events, which lists a session's history and then follows the live stream without repeats, brings four imports:

```java
import com.anthropic.core.JsonValue;
import java.util.HashSet;
import java.util.Map;
import java.util.Optional;
```

`JsonValue` belongs to the Anthropic Java SDK, in `com.anthropic.core`, and the other three come from `java.util`. `HashSet` holds the event ids already seen. The remaining three make up the type of an event's raw JSON object, from which the `id` is read:

```java
var seenEventIds = new HashSet<String>();
Optional<Map<String, JsonValue>> obj = event._json().orElseThrow().asObject();
```